# Questions an organization Owner may get about "Start fresh" in Claude

People on a Claude Team or Enterprise plan sometimes also hold a personal Claude account on the same email address. "Start fresh," found in the organization account under Settings > Account > Close your personal account, closes that personal account without bringing any of its work into the organization. These are answers an Owner can pass along.

**"Will deleting my personal account damage my work account?"**
No. The last step is to confirm and click "Delete account," and it leaves the Team or Enterprise organization account as it was. For the personal account, though, the click is irreversible.

**"I pay Anthropic directly for Max. Do I have to cancel first?"**
A paid plan bought directly from Anthropic is canceled for you as part of "Start fresh," and you get a prorated refund. App store purchases differ. Google Play subscribers should check Google Play and cancel there if the plan remains active. Apple App Store subscribers aren't offered "Start fresh" until their plan has ended.

**"A colleague saw 'Download your data,' but I don't. Why?"**
That option, which provides a copy of chats, projects, and memory without the original uploaded files, isn't there for every account. When it's missing, no download is available for yours.

**"My download link is dead. Can you help?"**
Possibly. The emailed link expires after 24 hours and may work only once. When it has expired or won't open, the fix is to contact Support, and an Owner of the organization may need to be the one who reaches out for the member.